Claude Platform on AWS counts as a cloud platform for the purposes of Enterprise Frontier Safeguards (EFS). That matters when an offering is classified as non-promptable. On any cloud platform, Claude Platform on AWS among them, a business offering EFS to its own customers through a non-promptable offering should ask its account team which requirements apply, and should do so before creating a single user profile.